**`forced_tool_choice_supported`**

`forced_tool_choice_supported` is a field of a `models.settings` entry, which changes or adds a model in the catalog of a self-hosted Claude Managed Agents server. The field says whether the model accepts a request that forces it to call one tool. The server sends that kind of request for a single purpose, which is to run a `web_search` or `web_fetch` call. When the field is `false`, the server never forces a tool on that model.